**Runners stuck on the metadata address**

A cloud engineer finds that none of his Claude Code self-hosted runner pods start. The init container fails after 60 seconds because `169.254.169.254` still answers, and he is tempted to delete that test immediately.

His runners sit behind the self-hosted Agent Proxy (public beta) on Kubernetes. The `wait-for-egress-rule` init container delays each runner until outside addresses are blocked and the proxy answers, and it includes this test, where `connects` is its helper for trying a TCP connection:

```bash
! connects 169.254.169.254 80
```

A cloud's metadata control can leave that address answering. In that case, removing the test is allowed, but only after two checks. He first confirms that no credentials or token come back from the address, and that the node's user data doesn't contain a secret. Only when both hold does he take that address's test out of the init container.